**Q: What exactly should I ask Claude for when I want to revise my own skill from Chat? I'm on Claude Desktop for Claude for Government and don't want to mangle it.**

Claude can't edit a saved skill itself, so have it produce a full replacement. Describe the change, then ask Claude to read the skill's `SKILL.md` (its instructions file), write the whole updated skill to a new file named `SKILL.md`, keep the skill's name, and show you the file.

Next, read what Claude wrote, select **Save plugin** or **Update** on the file, and confirm. Read carefully, since you can't undo the update. Versions earlier than 19.39161.0 show **Save skill** in place of **Save plugin**, and on Windows this method needs Claude Desktop 4.16336.0 or later.